**Q: We're thinking about how to roll out a Slack agent ourselves. Where did Firecrawl start with Claude Tag, what did they hook up, and does every new hire need to configure something on their laptop?**

Firecrawl started Claude Tag, Anthropic's agent for team channels, in its support and engineering Slack channels and in the channel for Firebrain. Firebrain is Firecrawl's internal collection of company knowledge, skills and tools. After that, the team connected GitHub and BigQuery analytics, with the BigQuery access read-only.

New hires don't need local configuration. Anthropic's case study explains that each channel carries its own shared instructions and tool access, so a new teammate can tag Claude with no local setup.